The rollout looked clean, but an engineer at a seed wholesaler wants evidence that no pod behind the order-lookup assistant still holds the outgoing credential. Opening each pod's definition by hand is slow.

On a Helm install of a Claude Enterprise MCP tunnel, a single command prints the connect token Secret that each pod reads. It selects the gateway pods and shows the Secret behind their `TUNNEL_TOKEN` environment variable:

```bash
kubectl -n mcp-tunnel get pods -l app.kubernetes.io/instance=mcp-tunnel,app.kubernetes.io/component=gateway \
  -o jsonpath='{..env[?(@.name=="TUNNEL_TOKEN")].valueFrom.secretKeyRef.name}'
```

The check follows the step that sets a new Secret name in `tunnel.connectTokenSecret`. The replacement continues only when the output contains the new name and no other one. Seeing the old name means the engineer must not move on, because revoking a token disconnects an install that uses it. With another install name, swap it in for `mcp-tunnel` in the command.